# Code review: Python cleanup script for Claude Tag channels

The script reads a Slack channel with the Anthropic Python SDK and classifies failed removal requests. It targets the Claude Tag API, in beta for Claude Enterprise organizations only. `next_step` is the author's own helper.

```python
client = anthropic.Anthropic()

channel = client.beta.organization.claude_tag.slack_channels.retrieve(
    "slch_011CZkZmRt4vNq8sHbYw2KdX"
)

def next_step(status, error_code):
    if status == 400:
        return "turn Claude off on the channel, retry"
    return "give up"
```

**The `slch_` ID is the only key.** This API ID can change, and the old value then returns `404`. Store Slack's own workspace and channel IDs so that the channel can be looked up again.

**All `400` responses share one branch.** Turning Claude off fits only `slack_channel_enabled`. A `400` with no `error_code` has two other causes, which apply to every organization regardless of Claude's state. A group direct message should be skipped. A channel with certain owner-managed settings, such as a restricted runner pool, needs an organization owner to remove it in claude.ai.

**Group direct messages can't be filtered by a field.** Claude's use sets one up like a channel, so it is listed and readable, and its Slack ID looks like a channel's. The error message of a rejected change identifies it, so log that message. The current branch would also fail again, because an update with settings returns `400` for a group direct message, as removal and Bundle attachment do.

**`503` deserves a retry.** It means the API couldn't read the settings that show whether Claude is on, and nothing was removed.

```python
def next_step(status, error_code):
    if status == 503:
        return "send again"
    if status == 400 and error_code == "slack_channel_enabled":
        return "turn Claude off on the channel, retry"
    if status == 400 and error_code is None:
        return "read message: skip, or ask an owner"
    return "report"
```